**Lab exercise: the life of a named `mcpdo` connection**

This exercise uses `mcpdo`, the experimental Model Context Protocol (MCP) client from `@modelcontextprotocol/inspector`. It assumes an interactive terminal and a catalog (the saved list of servers) with an entry `my-server` that offers an `echo` tool.

**Part 1.** Run the standard sequence, leaving out the final disconnect for now:

```bash
mcpdo servers/list
mcpdo connect my-server
mcpdo @my-server tools/list
mcpdo @my-server tools/call echo message:=hi
mcpdo @my-server resources/read file:///tmp/notes.txt
mcpdo connections/list
```

The connection is called `my-server` because a catalog connection is named after its entry.

**Part 2.** Open a second shell and address the same connection with the flag form. `--conn` is shorthand for `--connection`, and it selects the same connection as `@my-server`:

```bash
mcpdo --conn my-server tools/list
```

The flag is the only option for a connection named after a URL, because `@name` is limited to letters, digits, `_`, `.` and `-`.

**Part 3.** Make the connection the default, then omit its name:

```bash
mcpdo connections/use my-server
mcpdo tools/list
```

The first command changes which connection counts as most recently used, and the server receives nothing from it. The second succeeds because you are on an interactive TTY. In a script or agent, where stdin is not a TTY, it would be an error unless `MCP_ALLOW_DEFAULT_CONNECTION=1` were set.

**Part 4.** Close the connection:

```bash
mcpdo disconnect my-server
```